AWS credentials authenticate the example request that reads a Managed Agents agent from Amazon Bedrock. The access key ID and secret access key are passed to curl's `--user` option, joined by a colon, while `--aws-sigv4 "aws:amz:$AWS_REGION:bedrock"` signs the call with AWS SigV4 for the `bedrock` service. The session token goes in the `x-amz-security-token` header. The AWS Region also appears in the hostname, `https://bedrock.$AWS_REGION.amazonaws.com`. This is how the example reaches the beta Get Agent (Amazon Bedrock) endpoint of the Claude API.